**`allowManagedPermissionRulesOnly` and merged allow rules**

`allowManagedPermissionRulesOnly` is a Claude Code key that an organization can set to limit which of your own permission rules apply. It qualifies the usual behavior of `permissions.allow`, a list that Claude Code merges across scopes instead of taking from one file. Because of that merging, the allow rules from your organization's managed settings are in force together with the ones you wrote, which is expected and not a fault in your configuration.